A data analyst drafting a request in Claude Code notices that he typed the wrong table name and wants to rewrite one line entirely. His habit is to delete the text with arrow keys and Backspace, then retype it. With vim editor mode enabled (`/config` → Editor mode), the change commands in NORMAL mode handle these corrections.

`cw` changes a word, `ce` changes to the end of the word, and `cb` changes backward. `C` changes from the cursor to the end of the line, and `cc` changes the whole line. For a one-character typo, `r{char}` replaces the character under the cursor, so `r7` turns it into a 7. Two substitute commands switch to INSERT mode for typing: `s` deletes the character under the cursor first, and `S` clears the line first. `Esc` returns to NORMAL mode.